**Fallbacks in the Anthropic PHP SDK**

Server-side fallbacks on refusal became supported in the Anthropic PHP SDK with version 0.28.0 (2026-06-09). Version 0.35.0 (2026-07-01) then added a client-side fallbacks middleware, intended for API providers that do not support server-side fallbacks. In version 0.40.0 (2026-07-24) the SDK gained a default option for server-side fallbacks, and the client-side fallback credit token types were expanded.